Developers who host repositories on GitHub or GitLab and want AI-generated code review within reach of Claude Code can find a plugin for that purpose on the claude.com marketplace. The plugin connects Claude Code to an agent that reviews code using AI and works with both of those platforms. That agent, and the marketplace plugin named after it, is Greptile.